Files do not all have to be mounted at the moment a Managed Agents session starts. If a second spreadsheet arrives while the session is open, PHP code can upload it and then hand its file ID to the session. The Claude PHP SDK call for that second step is the beta method `$client->beta->sessions->resources->add()`. It answers with a session resource whose ID starts with `sesrsc_`.

```php
use Anthropic\Core\FileParam;

$file = $client->files->upload(
    file: FileParam::fromResource(fopen('extra.csv', 'r'), contentType: 'text/csv'),
);

$added = $client->beta->sessions->resources->add(
    $session->id,
    type: 'file',
    fileID: $file->id,
);
```